**Briefing: the Claude for Manufacturing plugin does not write to Infor M3**

*The rule.* The plugin's ERP connector file, `shared/erp-connectors.md`, contains a record-by-record table of the M3 calls that skills may make, such as `MMS060MI_List` for on-hand stock and `PMS100MI_Get` for work orders. No skill calls an M3 transaction outside that table. The file states that this holds "approval or not", so a user's consent does not unlock an extra transaction. It is the same write guard that the plugin applies to Oracle NetSuite, described in `approval-gates.md`.

*What the server offers.* The Infor M3 server does expose write transactions, and the connector file lists what they can do:

- **Customer orders:** add, change and delete.
- **Work orders:** create, hold, split, reschedule and delete.
- **Purchase orders:** approve and change.
- **Item prices:** change.
- **Pick lists:** confirm.
- **Orders:** release.

The file says that none of these is ever called.

*What a user gets instead.* A request for one of these writes is answered with a draft. The file's own example is "release MO 4001015937", where MO stands for manufacturing order. The skill is told to prepare a draft of that change for a person to carry out in M3, and to say that nothing was changed. The release happens only if someone then enters it in M3.

*What plant staff should expect.* Whether the request is to reschedule a work order, approve a purchase order or confirm a pick list, the outcome is the same pair of things: a draft and a statement that M3 is unchanged.